**Audio levels from 0 to 9, and other audio events in the Zoom Video SDK**

A level between 0 and 9 is what the Zoom Video SDK for Windows passes when a user's audio level changes, through this `IZoomVideoSDKDelegate` method:

```cpp
void onAudioLevelChanged(unsigned int level, bool bAudioSharing,
                        IZoomVideoSDKUser* pUser) override {
    // Called when audio level changes (range 0-9)
}
```

Other audio events have their own callbacks. A host's request that the user unmute reaches `onHostAskUnmute()`. A switch of active speaker reaches `onUserActiveAudioChanged`. Muting or unmuting is signalled by `onUserAudioStatusChanged`.